**Sending charts and long documents to Claude Sonnet 5.6**

*First project with Claude here! I'd like to send a huge report plus some chart images, and get a long write-up back, maybe with a generated picture. Since the context is 1M tokens, can the reply be that long too?*

The reply has a separate, smaller limit. Claude Sonnet 5.6 has a context window of 1M tokens, but its max output is 128K tokens. That 128K figure is the limit on the synchronous Messages API.

Your inputs are fine, because the model accepts both text and images, which covers the report and the charts. The generated picture is not possible: Claude Sonnet 5.6 produces text as its output.